**Q: No MCP Working Group covers my topic. Who can sponsor my proposal?**

The Core Maintainer group can. SEP-3398, the Model Context Protocol release-cycle proposal accepted 2026-10-14, has each SEP (MCP proposal) sponsored by either a Working Group or the Core Maintainer group. Core Maintainer sponsorship is the direct path in three cases: process changes, proposals that span multiple groups, and topics with no established Working Group. It doesn't lower the bar, because the review and acceptance requirements are the same as for a Working Group-sponsored proposal. Relevant Working Groups are still consulted on this path, which preserves their domain feedback.